Before giving three freelancers admin-level AWS logins, the founder of a comic-translation tool asks whether encryption keeps them out of the Claude data stored in that account. It doesn't. The Terraform setup for Enterprise Frontier Safeguards (EFS) encrypts the S3 bucket with a KMS key that the bucket owner's AWS account root administers. The key is symmetric (`SYMMETRIC_DEFAULT`), used for `ENCRYPT_DECRYPT`, with rotation enabled and a 30-day deletion window, and S3 may use it to encrypt inventory reports.

Anyone in that account who can create IAM roles, or who has wide S3 and KMS rights, can read transcripts, review files and file metadata, delete files and cut off Anthropic's access. The founder should weigh that before sharing the account with the freelancers.